**Astronomer Data Agents: Scope and Components**

Astronomer Data Agents is a plugin in the Claude plugin marketplace, listed at claude.com/marketplace/plugins/astronomer-data-agents. Its listing describes it as a comprehensive data engineering toolkit for Apache Airflow and Astronomer. In Airflow, a pipeline is defined as a DAG (directed acyclic graph), and much of the plugin's work concerns writing, running and repairing DAGs.

According to the listing, the plugin equips Claude with 22+ specialized skills that span the full data pipeline lifecycle. The listing names five areas of work: authoring DAGs with best practices, debugging pipeline failures, tracing data lineage, profiling warehouse tables, and managing local and cloud deployments.

Alongside the skills, the plugin includes an Airflow MCP (Model Context Protocol) server. The listing says that this server provides full REST API integration, and it names four functions that the integration covers: DAG management, triggering, task logs, and system health monitoring.

Two further points in the listing concern the tools and data stores that sit around Airflow. For analytics engineering workflows, Astronomer Data Agents integrates with dbt, and it does so via Cosmos. For the warehouse layer, the plugin supports 25+ backends, of which the listing names three: Snowflake, BigQuery, and PostgreSQL. The listing's two counts therefore measure different things: 22+ is the number of skills, and 25+ is the number of supported warehouse backends.